**Exercise: complete the missing pieces of a spreadsheet export**

The Python script below asks `claude-opus-5-6` to build a workbook through the Claude Messages API with the `xlsx` Agent Skill (Anthropic's pre-built Excel Skill, which runs through the code execution tool). Supply blanks A to E.

```python
client = anthropic.Anthropic()
response = client.messages.create(
    model="claude-opus-5-6",
    max_tokens=4096,
    container={"skills": [{"type": "anthropic", "skill_id": "xlsx", "version": "latest"}]},
    messages=[{"role": "user", "content": "Create an Excel file that tracks library loans"}],
    tools=[{"type": "<A>", "name": "code_execution"}],
)

file_ids = []
for item in response.content:
    if item.type == "<B>":
        content_item = item.content
        if content_item.type == "<C>":
            for file in content_item.content:
                file_ids.append(file.file_id)

for file_id in file_ids:
    file_metadata = client.files.<D>(file_id=file_id)
    file_content = client.files.<E>(file_id=file_id)
    file_content.write_to_file(file_metadata.filename)
```

**Answers**

- A is `code_execution_20250825`, the tool type that accompanies the Skill.
- B is `bash_code_execution_tool_result`, the top-level block in `response.content`.
- C is `bash_code_execution_result`. One level further down, its `.content` list holds `bash_code_execution_output` blocks, each with a `file_id`.
- D is `retrieve_metadata`, which supplies the `filename` used for saving.
- E is `download`, whose result offers `write_to_file`.

**Extension.** After several practice runs, you want to see which files the Files API holds and discard one. Iterating over `client.files.list()` lets you print each file's name and creation time, and `client.files.delete` removes a file by its ID:

```python
for file in client.files.list():
    print(f"{file.filename} - {file.created_at}")

client.files.delete(file_id="file_011CNha8iCJcU1wXNR6q4V8w")
```

The listing shows `filename` and `created_at` for every file, and the ID passed to `delete` above is an example value to replace with your own.